Request changes are part of what Anthropic's "Fallback models" reference covers for Claude Platform. Besides listing the models that can take over a request another model declined, it states what to change in the request when they do. Fast mode illustrates why edits can be needed: in client-side fallback, an entry that leaves `speed` out retries a `speed: "fast"` request at `"fast"`, which returns a 400 error on a model with no fast mode.